Only 0.8% of sampled sessions were labeled customer support, and 1.8% were labeled meeting and conversation intelligence. Those two small shares were reported by Anthropic in "How people are using Claude Cowork," a study drawing on 1.2 million sessions gathered in May 2026 (the 11th through the 31st). Like every number in that report, they describe proportions of the sampled Claude Cowork sessions rather than absolute usage.